**Is naming just the extra file in `COMPOSE_FILE` enough?**

*Question:* Our self-hosted Claude Managed Agents stack adds `docker-compose.egress.yml` on top of the base file. For the upgrade I was going to set `COMPOSE_FILE` to only that extra file. OK?

*Answer:* That list is incomplete. When a Docker Compose stack uses extra Compose files, `COMPOSE_FILE` has to name all of them, and the base `docker-compose.yml` counts. For your stack, run this in the terminal you use for Compose commands:

```bash
export COMPOSE_FILE=docker-compose.yml:docker-compose.egress.yml
```

If you also have a `docker-compose.override.yml`, add it to the same colon-separated list. Set the variable while setting up the terminal, before you prepare the new release's files.